Deciding where to host a desktop-automation project built on Claude starts with ruling out Claude Managed Agents, where screenshot, mouse and keyboard control isn't currently available. Seven platforms remain, all marked stable: Microsoft Foundry, Claude Models on Google Cloud (Google managed), Claude Models on Google Cloud (Anthropic managed), Amazon Bedrock (bedrock-runtime), Amazon Bedrock, Claude Platform on AWS and the Claude API. The feature in question is the computer use tool, whose toolset is `computer_toolset_20260801`.